A restaurant booking service has an MCP server that requires a token. While defining the reservation agent, the developer looks at the server entry, `{"type": "url", "name": "my-tools", "url": "https://my-mcp-server.example.com/sse"}`, and tries to work out where the token belongs.

In Claude Managed Agents, authentication does not go in the agent's `mcp_servers` declaration. Credentials for MCP server URLs are kept in a vault, a separately created store of credentials, and the session attaches it. With the Python SDK, the vault's ID goes in the `vault_ids` list of `client.beta.sessions.create`:

```python
session = client.beta.sessions.create(
    agent=agent.id,
    environment_id=environment.id,
    async_tools={"type": "enabled"},
    vault_ids=[vault.id],
)
```

Here `agent`, `environment` and `vault` already exist, and the vault holds the credential for the booking server's URL. The agent declares which server to use, and the session attaches one or more vaults.